**`redraw` is still needed for values left in variables**

`redraw` is a function in the example Claude Code mod `hello-tabs` that wraps `$.ui.invalidate('ui.render')`, the call asking Claude Code to draw the mod's sites again. When `hello-tabs` moves `count` into `$.state`, writes to `count` redraw the pane without that call. The mod keeps `redraw` for its tab buttons, however, because `tab` remains a module-level variable and Claude Code can't tell when a variable changes. Any mod that migrates only part of its data follows the same rule: the remaining variables need an explicit redraw.